**Fingerprints compared, and one CA listed for our Claude Enterprise MCP tunnel matches nobody's memory. Do we treat it as a breach right away?**

Rule out the ordinary explanation first. An unfamiliar certificate authority (CA) under **Certificates** on the tunnel's page may be an old one that an install still serves. Work with an Owner through the procedure for revoking an unused certificate, which checks for that case at the start.

If the CA is still unexplained after the check, also carry out the response for a compromised MCP tunnel. That holds even when the Owner has already revoked the CA. Keep in mind how one could get there: the holder of a setup token can add a CA until the token is revoked or expires.